Marta builds an iPhone app on her own and has started using Claude Code for her daily work. She wants tooling in Claude Code that understands her Swift code as a language, with its types and symbols, rather than as plain text. The Claude plugin marketplace lists a plugin for this purpose, called Swift LSP. It integrates SourceKit-LSP, Apple's language server for Swift, with Claude Code. A language server is a program that analyzes code in a particular language and supplies information about it to other tools. Through that connection, Swift LSP provides code intelligence for Swift projects inside Claude Code. Marta's step is to find Swift LSP in the marketplace and install it for Claude Code.